**Duplicate handling in tres-import-contacts**

The tres-import-contacts skill in the TRES Finance plugin for Claude Code deduplicates the rows of a contacts file by address, comparing addresses case-insensitively. When an address appears more than once, the last occurrence is kept, on the reasoning that the user likely corrected the entry. The skill also has Claude warn the user that duplicates were found.